**Tracing calls to Claude's OpenAI-compatible endpoint**

An application that sends authenticated requests to `POST /v1/chat/completions` on the Claude API gets an OpenTelemetry span from the API for each of those calls. Beneath that span sits one `anthropic.model_request` child per model request. Anyone familiar with the API's `anthropic.messages.create` span will recognize the layout, because only the triggering request, the child spans and some attributes are different. In a tracing tool, the span appears under the name `anthropic.chat.completions.create`.